**Deleting and re-creating a locked Claude Tag rule isn't a workaround**

After an update to one of a Bundle's allow or block rules is refused, removing the rule and adding a new one can look like a way around the problem. With the Claude Tag API (beta, Claude Enterprise organizations only), that route is closed for read-only domain entries, because deletion is refused just as editing is. These entries carry `read_only` set to `true`, and the API can do nothing with them except read them. Either kind of write gets a `400` response whose error code is `domain_read_only`.